Claude Tag-managed Bundles are Bundles that Claude Tag handles itself, such as one that it creates for a Slack channel. A Bundle is a named set of access, for example connectors and repositories. The Claude Tag API, in beta for Claude Enterprise organizations only, leaves these Bundles out of its Bundle list. An audit that calls List Bundles and then lists each Bundle's targets doesn't see them.